Dmitri maintains software for a bicycle repair shop. He keeps pasting a sample object into his prompts, hoping that Claude will copy its layout for each repair note. He wants a proper place to declare the fields.

A custom tool definition on the Claude API gives him that place. In the April 2024 Claude Cookbook recipe on JSON extraction with tool use (Python, `claude-haiku-5-5`), every extraction tool is a dictionary inside a `tools` list, holding a `name`, a `description` and an `input_schema`. The schema has `"type": "object"`, a `properties` map that gives each field a `type` and usually a `description`, and a `required` list of field names. Dmitri's version follows that shape:

```python
tools = [
    {
        "name": "print_repair",
        "description": "Prints the details of a repair note.",
        "input_schema": {
            "type": "object",
            "properties": {
                "part": {"type": "string", "description": "The part that needs repair."},
            },
            "required": ["part"],
        },
    }
]
```